Moving an inference worker from Compute Engine into a Google Kubernetes Engine (GKE) cluster calls for no special kind of Anthropic configuration for Claude API federation. Three things carry over: the URL from which the identity token is fetched, the issuer `https://accounts.google.com`, and the `email` claim. This sameness holds once the pod's Kubernetes service account has been bound to a Google service account, because the metadata server in GKE then issues a Google-signed token just as on Cloud Run and Compute Engine. The cluster feature that enables it is GKE Workload Identity.